Keeping the prompt cache while raising or lowering how many tokens Claude spends on later replies is possible mid-conversation. The amount of tokens that go into a response, and with it the balance between thoroughness and token efficiency, is governed by the effort setting. Supplying a per-message `output_config` alters the level for the turns that follow and leaves the cache in place. Claude Platform calls this per-message effort.